`subject_prefix: "repo:your-org/*"` tells a Workload Identity Federation (WIF) rule to trust GitHub Actions tokens whose `sub` claim starts with the organization's name. WIF exchanges such a token for a short-lived Anthropic access token to the Claude API. Used by itself, this prefix admits every repository the organization has. Without a `ref` constraint, it also admits `pull_request` runs triggered from forks, so anyone who can open a pull request against a matching repository could walk away with a federated Anthropic token.

```json
"match": {
  "subject_prefix": "repo:your-org/*"
}
```

The block above is the unsafe form and should be narrowed before use.